**Q: Does Anthropic host the browser when Claude uses the browser use tool? I assumed I'd send one request and get the finished answer back.**

No. The browser use tool on the Claude API is a client toolset (`browser_toolset_20260801`), so the browser belongs to your application and nothing runs on Anthropic's side. The work happens in an agent loop that you write.

Each round has three parts. Claude returns calls to member tools, the individual browser operations such as `navigate` or `read_page`. Your executor, the code that drives the browser, carries out those calls. Your application then sends the results back in the next request. The rounds repeat until Claude replies to the user in text instead of asking for more calls, so expect a series of requests for one task.